Finding a free slot, answering "What meetings do I have tomorrow?" or acting on "Schedule a team lunch for next Thursday at noon" all require Claude to work with the schedule on an Android device. Claude reads existing events to spot open time, and it prepares and adds new ones, whether single or recurring. Editing is conditional, since it depends on whether the user owns the event. These tasks rely on the calendar feature of Claude on Android, which asks for calendar access when it hasn't been granted.